Does every sync need a token? For an MCP tunnel stack in Claude Enterprise on Argo CD whose certificates are created with a setup token, it does not. After the first run that succeeds, no API call is made, which lets subsequent syncs go through without the token. The piece that behaves this way is the setup component. It still runs at each full sync, and it is left out only when you supply your own server certificate or when your chart values set `setup.skip` to `true`.